**Q: I've run close testing for years. Am I right that the sox-testing skill's Financial Close template reaches consolidation eliminations and the disclosure checklist, and doesn't stop at reconciliations?**

Yes, both are in it. The Financial Close template in the sox-testing skill of Anthropic's finance plugin (knowledge-work-plugins repository) lists five steps for period-end close and reporting controls. It begins by verifying account reconciliation completeness and timeliness. Next it tests journal entry approval and segregation of duties, and then verifies management review of financial statements. The fourth step tests consolidation and elimination entries, and the fifth verifies disclosure checklist completion. The matching control area argument is `financial-close`.